Claude Code and the consumer plans (Claude Free, Pro, Max, and Ultra) are both excluded from HIPAA readiness. HIPAA readiness is the Anthropic arrangement that lets an organization with a signed Business Associate Agreement (BAA) and a HIPAA-enabled organization process protected health information (PHI) through supported Claude API features. Its coverage applies to eligible features of the Claude API at `api.anthropic.com`, and it does not reach Claude Code or any of the four consumer plans.